**Can a file download go to an arbitrary OutputStream?**

*Experienced Java dev here. My code is built around `OutputStream`, so `Files.copy` to a path doesn't fit. What does the Anthropic Java SDK offer?*

Call `response.body().transferTo(...)` on the binary `HttpResponse` that `client.files().download(params)` returns. It accepts any `OutputStream`. Keep the download inside a try-with-resources block. The example targets a file stream, and you can substitute your own stream for that argument. Here `client` is an `AnthropicClient`, `params` holds the download parameters, and `path` is the destination.

```java
import com.anthropic.core.http.HttpResponse;
import java.nio.file.Files;
import java.nio.file.Paths;

try (HttpResponse response = client.files().download(params)) {
    response.body().transferTo(Files.newOutputStream(Paths.get(path)));
} catch (Exception e) {
    System.out.println("Something went wrong!");
    throw new RuntimeException(e);
}
```